A blank white tab with no explanation was one way a crashed web page could appear in Claude Desktop's built-in browser. The release of 2026-12-29, v20.10192.0, replaced that white screen with a crash notice on more tabs. After the notice, the Reload button restored text that the user had entered, and this worked in many forms.